**Two coding setups at Ramp, compared**

Office Hours with Boris Cherny is a series in which the Anthropic engineer who created Claude Code interviews technical leaders about building with it, about organization design and about changing workflows. During the episode titled "Building for the model that doesn't exist yet," Cherny asked two Ramp guests how they code, and their answers differed.

| | Austin Ray, Staff Software Engineer | Rahul Sengottuvelu, CTO |
|---|---|---|
| General style | "Pretty vanilla" | "Increasingly background heavy" |
| Where work runs | iTerm2, no IDE, as many panes as his monitors can handle | Many sessions fanned out in the background, with local Claude Code for some tasks |
| Habits named | A good amount of subagent use and adversarial review | Mostly information gathering, such as why memory is spiking on a service |
| Stated reason | He thinks vanilla is the best way to learn the models | Local dev constraints and less need for hand-holding |

Ray keeps Claude Code barebones. He runs few plugins, skills or MCPs and a pretty simple CLAUDE.md, an approach he said was inspired by Cherny's Twitter posts.

Sengottuvelu goes local when the job is hands-on programming or closer debugging, or when he needs more services or context on his computer. Asked whether this had changed over time, he said Ramp has so many services, databases and message queues among them, that running several instances of local dev can become a constraint very quickly. He added that the latest models, in his view, require much less hand-holding: "sometimes you just gotta let them cook, get out of the way."